Two different `.claude/` directories can be in play when a Claude Code plugin creates files: the project's and the plugin's. For rules made with the `/hookify` command of Anthropic's hookify plugin, the correct one is the project's, located in the current working directory. A path such as `.claude/hookify.dangerous-rm.local.md` should therefore resolve inside the project. Confirming this location is also the first check the command file lists when a rule does not trigger.